December 16, 2026, was the date Anthropic set for ending access on Pro, Max, Ultra, and Team plans, while Enterprise plans were given until January 8, 2027. App users and admins had heard this schedule earlier in December 2026, before the public announcement on December 15. The deadlines applied to the standalone Claude Science app, as the product moved into Claude on web and desktop.